An oral-history archive holds 700,000 words of interview transcripts. Its developer remembers a rule of thumb of 750,000 words per million tokens and expects everything to fit in a single Claude Fable 5.1 request.

That rule describes models older than Claude Opus 4.7. A tokenizer splits text into the tokens that a model counts, and the current Claude tokenizer arrived with Claude Opus 4.7. On it, 1M tokens corresponds to roughly 555k words, or about 2.5M Unicode characters.

By that estimate, 700,000 words exceeds the 1M-token context window of Claude Fable 5.1, so the transcripts need to be divided across at least two requests. A quick pre-check can compare each part's character count against the 2.5M figure. Both numbers are approximations, so the parts should leave a margin.